**Receiving Claude's structured reply when the fields are decided at runtime in Rust**

A Rust tool that builds its JSON schema while running may have no struct that matches the reply. It can still read the result of a structured outputs request by holding it as generic JSON, declaring the variable with the type `serde_json::Value`. After `client.messages().create(params).await?` returns, the Claude Rust SDK method that fills that variable is `parse_output()`, and a trailing `?` can follow it.

```rust
let response = client.messages().create(params).await?;
let record: serde_json::Value = response.parse_output()?;
```